A freelance developer is connecting a yoga studio's booking site to Zoom. During sign-in, Zoom sends back a four-digit number starting with 47, and she wants to know whether it belongs to the authorization step and where it is explained.

The partner-built Zoom plugin in Anthropic's knowledge-work-plugins GitHub repository, a Claude plugin for planning, building and debugging Zoom integrations, has a troubleshooting page for common OAuth errors. That page gives 4700-4741 as the range of common Zoom OAuth error codes. If her number falls between 4700 and 4741, it is in that range.

The troubleshooting page does not explain each code. It points to a separate file, `references/oauth-errors.md` in the plugin's `skills/oauth` folder, as the complete error reference. She opens that file to get the details of her specific code.